In a Claude Models API response, `line` identifies the model line each model belongs to. Claude Opus 4.5 reports `opus`, and so does Claude Opus 4.6. A model that belongs to no line has `line` set to `null`. The field exists for grouping, such as in a model picker, and code should read it rather than guess the line from `id`. The set of values isn't fixed, since Anthropic might add more lines.